**Q: We're on a Team plan and none of my scheduled tasks will move to the cloud in Claude Desktop. What should I ask our admin to look at?**

Ask the admin to check two things, which apply on both Team and Enterprise plans. First, **Scheduled tasks** must be enabled. Second, either **Chat and Cowork unified** or **Cowork in the cloud** must be enabled along with it. If you're assigned a custom role, that role needs the same access.

Some tasks stay on the computer anyway, such as ones that run more than once an hour or use a project saved locally.